**Q: The device stays connected, yet Claude Desktop isn't refreshing expired credentials in our SSH remote sessions. What should I check?**

Renewal depends on your setup:

- **Credential helper:** it must return a new token when run again, and `inferenceCredentialHelperSilentRefreshEnabled` must remain `true`.
- **Identity provider sign-in:** the identity provider has to issue a refresh token.
- **LLM gateway:** it must reply to an expired token with HTTP 401 or 403; renewing after a 403 needs Claude Desktop 5.11492.5 or later.

There are also cases with nothing to renew. If the host's launcher starts Claude Code, or the Claude Code engine uses an AWS or Google sign-in on the host, Claude Desktop never passes an inference credential, so it doesn't renew one either.